**Which header is optional when listing role permissions**

One of the two headers specified for listing a role's permissions in the Claude API may be left off, and the other has no optional label. The optional one is `x-api-key`, a string. The one listed without that label is `anthropic-version`, also a string. Both belong to the List Compliance Role Permissions endpoint, whose curl example omits `x-api-key`, sends `anthropic-version: 2026-10-21`, and passes its key in an `Authorization: Bearer` header.